**Which Claude Code version brought over connectors from claude.ai**

People who wanted to use their MCP connectors from claude.ai while working in Claude Code got support for it on February 18, 2026. Two versions carry that date in this stretch of releases, 2.1.46 and 2.1.47, and the connector support was in the earlier one. The feature was reported for 2.1.46 as support for using claude.ai MCP connectors in Claude Code.